**Q: My code lives on a cloud VM. Can the Claude desktop app work there, and do I have to preinstall Claude Code on the box? What happens if I disconnect mid-task?**

Pick the **SSH** environment from the environment selector in the **Code** tab. It connects to a remote machine over SSH, such as your own server, a cloud VM, or a dev container. You have to add a connection before you can use it.

Preinstalling isn't necessary, because the desktop app installs Claude Code on the remote machine automatically the first time you connect.

A running task can keep going while the desktop app is disconnected. One limit applies: with a Claude account, the task can stop when its sign-in expires.